**Q: Claude Code says Code Mode doesn't work with one of my plugins yet. Do I need to uninstall everything I've added?**

No, disabling is enough, and updating is an alternative. Code Mode is the experimental feature in which Claude writes JavaScript to make tool calls, and two related reasons can keep it from starting.

For either `it doesn't yet work with the plugin` or `it doesn't yet work with an installed mod`, you can update Claude Code to meet Code Mode's mods requirement. To stay on your version, run `/plugin` and do the following:

- For the plugin reason, disable each plugin that the reason names. If your organization turned one on, ask your administrator to turn it off.
- For the mod reason, disable each mod you installed.

Finish by starting a new session.